**Reading a model ID in gateway traffic from Claude Code**

An ID like `claude-opus-4-8` is an Anthropic ID, while `us.anthropic.claude-opus-4-8` is the form Amazon Bedrock uses. A gateway operator can expect the first kind by default from Claude Code clients that speak the Anthropic Messages format. Provider-style IDs such as the second are the default for clients connected in the Amazon Bedrock or Agent Platform format, where Claude Code follows the naming of the provider in question.